**Where permission rule warnings appear in a text-output `-p` run of Claude Code**

When you run Claude Code non-interactively with `-p` and text output, check stderr for problems with your permission rules. Claude Code writes these warnings there in their longer wording, not as the short row that an interactive session on v2.1.305 or later shows under its startup banner. A deny rule mistyped as `Bsh`, a tool name Claude Code doesn't recognize, produces the stderr line `Permission deny rule "Bsh" matches no known tool — check for typos.`